**Halfway through a Claude Managed Agents session I added a skill to the mounted repo. Why isn't it picked up?**

Skill discovery happens once per session. When a session mounts a GitHub repository through a `github_repository` resource, Claude Managed Agents (beta) loads any skills in the `.claude/skills` directory at the repository's root, reading from the repository state that was checked out at session start. A skill added later in the session falls outside that single discovery pass.

Two things to confirm for the next session: the skill sits in the root `.claude/skills` directory, and it exists on the branch or commit the session checks out. That is the default branch unless the resource's `checkout` field selects another branch or commit.